**Q: Import path for ToolError in the MCP Python SDK v2? An example would help.**

In version 2 of the MCP Python SDK, import `ToolError` from `mcp.server.mcpserver.exceptions` and raise it inside a function decorated with `@mcp.tool()`. This room booking tool reports an unknown room ID:

```python
from mcp.server.mcpserver.exceptions import ToolError

@mcp.tool()
async def book_room(room_id: int, day: date, hour: int) -> dict[str, Any]:
    response = ...  # send the booking to the booking API
    if response.status_code == 404:  # no room has this ID
        raise ToolError(
            f"No room has the ID {room_id}. "
            "Call find_available_rooms to look up the room's ID."
        )
    ...
```

When the booking API answers with status 404, the `raise` line stops `book_room` and sends Claude the message. Its first line says what went wrong, and its second names `find_available_rooms`, the server's tool that lists room names and IDs, as the next step.